**I'm building the UI for an MCP client. If something arrives without a `title`, do I always fall back to `name`?**

Almost always, with one exception for tools. In Model Context Protocol (MCP) version 2026-07-28, `title` is the optional human-readable label meant for UI contexts, and `name` is the identifier meant for programmatic use. The general rule, which applies to an `Implementation` (the object describing an MCP implementation), is that `name` should be displayed when `title` is not provided.

A `Tool` has an extra step. If a tool has no `title` but does have `annotations.title`, that value should take precedence over `name`. For a tool lacking `title`, then, look at `annotations.title` first and display `name` only when that is missing too.